**Q: New to Claude Code here. A plugin author pointed me at their GitHub repo and said to "add the marketplace". What do I actually type?**

Inside a Claude Code session, run this command, replacing the placeholders with the repository's owner and name:

```
/plugin marketplace add <owner>/<repo>
```

A marketplace is a catalog of plugins, and one that an author publishes in their own repository is a third-party marketplace. The command registers that repository with Claude Code so you can install plugins from it afterward with `/plugin install <plugin>@<marketplace-name>`.

One caution comes before any of this: these marketplaces aren't reviewed by Anthropic. Go through the Claude Code "Plugin security and trust" guidance first, then run the command.